A snapshot test at a bicycle rental app compares an error from Anthropic's Compliance API word for word, and the production handler uses the same string to decide what to do. The string is the current message of the 429 returned when the server is busy with large transcripts:

```text
Too many large session transcripts are being read at once. This is not a limit on your organization. Retry this request after the number of seconds in the retry-after header.
```

That wording is stable enough for a runbook, but it might be reworded, and the handler would then stop matching. Status 429 and type `rate_limit_error` don't identify the error either, because real rate limits share both. The dependable marker is the error code, which this Python check reads from the parsed JSON body:

```python
details = body["error"].get("details") or {}
server_busy = details.get("error_code") == "transcript_read_server_busy"
```